**I only add a short request ID to the system prompt. Surely that's too small to cause `system_changed`?**

Size doesn't matter here, because prompt caching on the Claude API needs the start of the prompt to be byte-for-byte identical. Cache diagnostics returns `system_changed` when the `system` parameter differs from the previous request, typically because a request ID, timestamp or other per-request value was interpolated into it. Make the system prompt a byte-stable constant and move the changing value into the `user` message you're about to send. In Python:

```python
SYSTEM = "You are a support assistant."  # identical on every turn

messages.append(
    {"role": "user", "content": f"Request ID: {request_id}\n\n{question}"}
)
```